In the Claude API, "client toolset" describes `computer_toolset_20260801` (computer use) and `browser_toolset_20260801` (browser use). Placing either one in a request's `tools` array as a single entry declares a whole group of member tools. That group is fixed: Anthropic writes each member's name, description and input schema. Execution stays on the developer's side, because the application runs every call made to a member.